**Shared voice profile in the grant-rfp-writer skill**

The grant-rfp-writer skill, part of Anthropic's Small Business plugin, includes a drafting reference that covers funder correspondence as well as the proposal itself. It directs Claude to read the shared voice profile before writing three kinds of text: cover letters, question submissions, and any correspondence with a program officer. The stated aim is that these pieces sound like the applying organization rather than a proposal shop.